The required context for biotech due diligence with Claude is three kinds of PDF: the SEC filings (10-K, 10-Q and proxy), the clinical trial protocol, and the patent filings. That makes five documents, and all five should be attached in one message before the prompt is sent. What Claude returns is mostly determined by what it is given to read, so assembling the complete set deserves more effort than polishing the prompt's wording.